Removing an admin or changing an admin's role through code used to fail in Claude Console organizations, so a member-sync script could send those requests without effect. That stopped being a safe assumption on January 7, 2027. In most organizations the same requests can now go through, and you should check what your sync job submits for admins from the other system. The cause is the Admin API's new ability to manage admins.